Duplicate rows for a single counterparty can appear in TRES Finance results when an EVM address shows up in different letter casings, or once as a sender and once as a receiver. The fix is to key addresses on `accountIdentifier.lower()`, preserve the casing seen first, add up inflow and outflow transaction counts and fiat values across the duplicates, and drop any entry with an empty or null identifier. The TRES Finance plugin's `tres-export-3rd-party-contacts` skill for Claude Code applies this to the output of the `accountTxsSummary` query.